**Controls around Claude-written code at Deepgram**

Deepgram, which builds speech models, surrounds its use of Claude with testing standards, review, human accountability and central administration, according to Anthropic's case study of the company.

The testing standard came out of measurement. In an internal cohort analysis, Deepgram sorted developers by Claude usage and defined durable code as code that stayed in the codebase instead of being replaced later. Regular and power users produced such code at roughly 4–10x the rate of non-users, but the heaviest use drove about 9x higher churn. For that reason Deepgram set test-coverage standards for Claude-generated code higher, not lower.

Review is a second control. Claude performs code review against rubrics that reflect a project's place in its lifecycle, and it is told explicitly to remain alert to security issues without blocking on nits.

People hold the final responsibility. Each production change needs human sign-off, and each deliverable has one responsible human. Kris Efland, Deepgram's VP of Engineering, put the need this way: "Getting 'water through pipes' is easy now. Getting all the bugs out still requires reading the code."

Administration completes the set. Deepgram handles customer data under HIPAA, SOC 2, GDPR, PCI-DSS and CCPA, so it requires Enterprise licenses in which training is off by default and users cannot change that setting. The whole company moved to Claude Enterprise in a hard cutover in mid-2026, with SSO. Retention, tool permissions and allowlists for the Model Context Protocol (MCP) are managed centrally, and accounts for new hires are auto-issued before their first day.